A data engineer at a subscription business gets a dozen messages a week from colleagues who need one number and can't write a query. Most don't know which table holds it. He wonders how to hand them his knowledge without teaching everyone SQL.

At Anthropic, the finance and strategy team shipped a company-wide data skill for Claude Cowork that anyone at Anthropic can install. Anthropic's guide "How teams at Anthropic use Claude Cowork" calls it the team's "true unlock." The skill knows the data warehouse schema, the naming conventions and the quirks of the tables. With that knowledge built in, a product manager or a sales manager can ask a question of the warehouse without knowing SQL or, in the guide's words, "which of seventeen tables has the number they need."